On Claude Opus 5.5, Claude Opus 5.6, Claude Sonnet 5.6 and Claude Fable 5.2, the model itself settles how much thinking to do, guided by the effort parameter, and this mode is always on. Its name is adaptive thinking. Claude Haiku 5.5 has it too, though its listing reads simply "Adaptive" and omits "always on". Earlier Claude models offered manual control through `budget_tokens`, a separate mode that is called extended thinking.